`enrollments.list`, under `client.organization.academy` in Anthropic's Python SDK, returns a Claude Enterprise organization's Claude Academy enrollments (one member's record in one course) from the Admin API. HIPAA readiness must not be enabled.

```python
client = anthropic.Anthropic()

enrollments = client.organization.academy.enrollments.list(
    order_by="updated_at", order="asc", limit=1000
)
```

Here the client gets its `read:academy` Enterprise Admin API key from the `ANTHROPIC_API_KEY` environment variable. Iterating over `enrollments` fetches additional pages on its own, so `limit` is the size of each page and not a ceiling on the total.